# Plain history or compaction? Choosing a setup for Claude conversations in TypeScript

Two facts shape this choice. The Claude API is stateless, so each request carries the full conversation history unless you use a message thread. And a history that is sent in full grows with every turn.

**Choose plain history when conversations stay short.** Keep an array typed as `Anthropic.MessageParam[]` and pass it to the regular endpoint of `@anthropic-ai/sdk`:

```typescript
import Anthropic from "@anthropic-ai/sdk";

const client = new Anthropic();
const messages: Anthropic.MessageParam[] = [
  { role: "user", content: "I'm planning a trip to Lisbon." },
  { role: "assistant", content: "Good choice. How can I help?" },
  { role: "user", content: "Which city did I mention?" },
];

const response = await client.messages.create({
  model: "claude-opus-5-6",
  max_tokens: 16000,
  messages,
});
```

**Choose compaction when conversations run long.** Compaction is a beta feature that automatically summarizes earlier context on the server. It starts when input tokens reach the compaction trigger, which is 150K by default. Check the model first: compaction is offered on Fable / Mythos 5/5.1/5.2, Opus 4.6+, and Sonnet 4.6+.

Turning it on means calling the beta namespace with two additions, a beta flag and a `context_management` edit:

```typescript
const history: Anthropic.Beta.BetaMessageParam[] = [
  { role: "user", content: "Let's plan a three-month itinerary." },
];

const reply = await client.beta.messages.create({
  betas: ["compact-2026-01-12"],
  model: "claude-opus-5-6",
  max_tokens: 16000,
  messages: history,
  context_management: { edits: [{ type: "compact_20260112" }] },
});

history.push({ role: "assistant", content: reply.content });
```

| Question | Plain history | Compaction |
|---|---|---|
| Call | `client.messages.create` | `client.beta.messages.create` |
| Status | Non-beta | Beta |
| History type | `Anthropic.MessageParam[]` | `Anthropic.Beta.BetaMessageParam[]` |
| Earlier context | Resent in full | Summarized server-side at the trigger |

Compaction comes with one obligation: the `compaction` block that the API returns has to go back on later requests, which is why the last line stores all of `reply.content`.